**Separate connect, read and write limits for Claude API calls in Python**

A single number of seconds is sometimes too coarse. To give connecting, reading and writing their own values, import `httpx2` and build a `Timeout` object for the client:

```python
import httpx2
from anthropic import Anthropic

client = Anthropic(
    timeout=httpx2.Timeout(60.0, read=5.0, write=10.0, connect=2.0),
)
```

Where one figure is enough, `Anthropic(timeout=20.0)` applies a 20-second default across the client's requests, and `client.with_options(timeout=5.0).messages.create(...)` gives one call five seconds. Each of these settings goes through the Anthropic Python SDK's `timeout` option.